**Making each outreach message easy to copy**

So that any single message can be copied and sent by hand, drafted outreach in Anthropic's small-business plugin arrives by default as an HTML page in the house style, where every prospect or sequence gets a card and every message sits in its own copy block. Owners whose preference is "best for skill" receive this same visual artifact. The format depends on the `Output preference` saved in the `## Business context` block, per the shared rule in `shared/artifact-style.md`, and a markdown file is never the default. The skill working this way is outreach-composer.